**Why every denial carries appeal rights**

A denial of a prior authorization request must always come with appeal rights, according to the instructions Claude follows when preparing one. The stated reason is that those rights are legally required, and leaving them out is counted among the common mistakes. Appeal rights information also appears in the final summary shown for a denied request, next to the specific denial reasons. Both the rule and the description of the rights as a legal requirement come from Decision & Notification, the second subskill of the Prior Authorization Review skill in Anthropic's anthropics/healthcare repository on GitHub.